`execute_office_js` is the Claude for M365 tool for which Claude writes scripts, and its failures are reported unevenly in the diagnostic log records sent to a custom OpenTelemetry collector. When such a script throws an error, or Office rejects one of its calls, the add-in sends a record for about one in a hundred of those failures. A script that times out sends a record each time, and so does one that the add-in refuses to run.